If a Claude API agent loop stops reading from its prompt cache partway through a task, check what changed between requests. Did the model, `speed`, task budget, `thinking` setting or top-level `effort` change? Caches belong to one model, and a new `thinking` or `effort` value should be treated as a full restart. Was a structured-output format added or altered, did a context-editing pass run, or does varying text sit above a breakpoint? A thinking block dropped by the API alters the messages cache from its position forward. All of these are cache-breakers to audit for.